**I listed the allowed values in an enum, so why did Claude send something else?**

*I assumed that an enum in a Claude API tool schema was all I needed. My `category` parameter has a very long list of options, and I got back one that isn't on it.*

Declaring the enum, the fixed list of allowed values for a parameter, doesn't rule this out. When tool parameter values land outside an enum, the likely cause is either that strict mode (`strict: true`) is missing or that the enum is too large. Your long `category` list makes the second cause worth checking.

Two fixes are recommended: shrink the enum to fewer options, or add `input_examples` to the tool definition that show valid choices in sample inputs.